A handover note for an aquarium-maintenance app says that the assistant's tools should run in asynchronous mode. The new maintainer reads through the setup script that defines the agent and its toolset and finds no such switch there.

The place to look is the code that starts each session. In Claude Managed Agents (beta), async tools are enabled in the session's creation parameters. With the Anthropic Rust SDK, `SessionCreateParams` takes `.async_tools(...)` after `.build()`, and the finished parameters go to the create call:

```rust
use anthropic::types::beta::sessions::{
    BetaManagedAgentsSessionAsyncToolsParams, SessionCreateParams,
};

let params = SessionCreateParams::builder()
    .agent(&agent_id)
    .environment_id(&environment_id)
    .build()
    .async_tools(BetaManagedAgentsSessionAsyncToolsParams::enabled());
let session = client.beta().sessions().create(params).await?;
```

The value `BetaManagedAgentsSessionAsyncToolsParams::enabled()` is what turns the setting on, while `agent_id` and `environment_id` are the IDs stored from setup.